**Load testing an MCP server from a browser, a script, or an open connection**

Whether a developer works in a browser, in a shell pipeline or CI job, or against a connection that is kept open between commands, a load test of a Model Context Protocol (MCP) server is available. Those three working styles correspond to the web client, the CLI client (`npx @modelcontextprotocol/inspector --cli`), and the experimental `mcpdo` connection client. Each belongs to the MCP Inspector, and each is a supported starting point for its concurrent and sustained load testing.